**`additionalContext` placement by hook event**

`additionalContext`, the string a Claude Code hook adds to Claude's context, lands in a position set by the event that fired:

* `SessionStart` and `SubagentStart`: at the start of the conversation, before the first prompt
* `UserPromptSubmit` and `UserPromptExpansion`: alongside the submitted prompt
* `PreToolUse`, `PostToolUse`, `PostToolUseFailure`, and `PostToolBatch`: next to the tool result

In each case Claude Code delivers it as a system reminder.